A contract manufacturer is trying out quoting help before its systems are hooked up. The operations lead asks what is lost without the business system, the record of what the plant can build, or the company mailbox.

The rfq-to-quote skill in the Claude for Manufacturing plugin gives a separate answer for each. Without the ERP (NetSuite or Infor M3), step 5, the bid/no-bid score, and step 6, the cost-history pull, both degrade to document-based comparables, and the chain says so instead of quietly producing weaker output. Without the capability profile, step 3 cannot run its constraint check, and the skill says that instead of reporting a clean check that never happened. Without Microsoft 365, the RFQ is accepted pasted or uploaded, and the chain is otherwise unchanged.